Any registered AI use case that might touch a practice a regulation bans is marked critical, whenever enforcement is due to start. Companies acting as builders, meaning they develop or provide AI systems, face an extra question: does the regime impose obligations at the model level, for example systemic-risk testing, copyright compliance, training data transparency or technical documentation? Both checks are part of the research that the `reg-gap-analysis` skill assigns to Claude in the AI Governance plugin of claude-for-legal, a repository from Anthropic.